A support engineer named Aiko is investigating a complaint about one particular Zoom co-browsing session. She already has that session's identifier and wants information on it alone, without pulling a list of everything live or past.

The Zoom Cobrowse SDK API has an endpoint for a single session. The Cobrowse SDK API reference in the partner-built Zoom plugin, in Anthropic's knowledge-work-plugins repository, summarizes it as "Get session details" and gives its operation ID as `Getasession`. The path is a template, so Aiko puts her identifier where `{sessionId}` appears and prefixes the base URL:

```
GET https://api.zoom.us/v2/cobrowsesdk/sessions/{sessionId}
```

Since the reference notes that scope names are defined per operation, she checks the Zoom API Hub page for this operation to find the exact scopes before implementing the call.